**So does Adam Ward's Monday digest at Anthropic go out without him signing off? And is there a record of what was sent?**

Yes to both. In his August 24, 2026 article, Ward said he still reads what goes out, but the system, built with Claude Code, no longer waits for his approval. When he went on holiday a few weeks earlier, the Monday send went off on its own "without a hitch." Each Monday's send is archived in full, so he can pull up exactly what any seller received on any date. Managers see their whole team's recommendations in a single roll-up.